**Image count limit per Claude API request**

The image count limit in the Claude API caps a single request at 600 images. The count covers all messages in the request, so images in earlier messages add to the same total as images in the latest one. One exception lowers the number: for models with a 200k-token context window, a request can hold at most 100 images.